**`EnableCaptions()` and `EnableMeetingManualCaption()`**

`EnableCaptions(true)` and `EnableMeetingManualCaption(true)` are the two `IClosedCaptionController` calls that set up manual closed captions, meaning captions typed by a person, in the Zoom Meeting SDK for Windows. The first enables the captions feature, and the second then enables manual caption mode. According to the Zoom plugin's Windows example in anthropics/knowledge-work-plugins, this setup is for the host only.

```cpp
SDKError err;

// Enable captions feature
err = g_captionController->EnableCaptions(true);
if (err != SDKERR_SUCCESS) {
    std::cerr << "Failed to enable captions: " << err << std::endl;
}

// Enable manual caption mode
err = g_captionController->EnableMeetingManualCaption(true);
if (err != SDKERR_SUCCESS) {
    std::cerr << "Failed to enable manual captions: " << err << std::endl;
}
```